Dialogue for villagers in a role-playing game comes from the Claude API, and the studio's eval marks each line as in character or not. The developer has already added repeated runs (reps) and more cases, yet the noise floor is still wider than the improvement she would ship on.

Two further levers follow reps and cases in order of cost. The first is changing the metric: a pairwise one, comparing two outputs against each other, or a continuous one, in place of the binary pass or fail. The second is trimming the set, during iteration only, to the discriminating cases, those that tell variants apart. Trimming carries a condition: a confirmation run on the full set comes at the end. If an LLM judge does the pairwise comparison, A/B order is randomised per case, or both orders are scored and averaged.